A school-timetabling product has already uploaded its own packaged scheduling method and received the ID `skill_abc123`. The developer also wants the assistant to handle Excel workbooks and cannot tell whether a ready-made ability and a home-built one can be combined.

They can share one list. In Claude Managed Agents (beta, header `managed-agents-2026-04-01`), skills are attached through the `skills` array of the CreateAgent body, and the `type` of each entry says where the skill comes from. An Anthropic skill uses `"type": "anthropic"` with a `skill_id` such as `xlsx`. A custom skill uses `"type": "custom"` with its own `skill_id` and a `version`, written as a string such as `"1"`.

```python
agent = client.beta.agents.create(
    name="Timetable builder",
    model="claude-opus-5-6",
    skills=[
        {"type": "anthropic", "skill_id": "xlsx"},
        {"type": "custom", "skill_id": "skill_abc123", "version": "1"},
    ],
)
```

This Python SDK call adds the beta header itself. An agent can hold up to 500 skills.